To plan for exam season, an online test-prep company charts the request ceilings on its Anthropic organization and on each workspace, sorted by the kind of limit group. Since an SDK update, every limit lands in an "unknown" bucket, although filtering by group still returns results.

Both observations fit API version `2026-10-21`, which newer SDK and `ant` CLI releases send by default. In Claude Platform's Admin API, responses for organization and workspace rate limits no longer include `group_type`, and no error reports the absence. The value now sits at `group.type`. This applies when listing limits and when setting a workspace's limits.

The `group_type` query parameter is unchanged, so a Python call such as `client.beta.organization.rate_limits.list(group_type=...)` stays as written. Only the code that reads the response needs to switch to `group.type`.